# What a prompt cache miss costs on the Claude API

Prompt caching stores the opening part of a prompt, the prefix, so that later requests read it at a low price. An entry is kept for a 5-minute or a 1-hour duration. A miss forces the prefix to be written again, so its price grows with the prefix. Anthropic's measurements show three routes to a miss.

**Expiry during a pause.** On a 20-issue triage job on Claude Sonnet 5.5, pauses placed before 5% of turns happened to land while prefixes were still small. The 5-minute setting therefore lost little: between 2% less and 12% more than the 1-hour setting across three runs, and only about 1% more once those sessions' own tokens were re-billed at 1-hour prices.

**A failed refresh.** Keep-alive requests are extra requests that refresh a 5-minute entry. In one Claude Sonnet 5.5 session with a 6-minute pause before every turn, 2 of 39 timed out. That session wrote 214,000 tokens where the other runs wrote 80,000 to 85,000, and it cost 38% more than the matching 1-hour session.

**A longer duration chosen late.** In tests on October 21, 2026, the first 1-hour request that added a turn to a conversation cached at 5 minutes read nothing and wrote everything at the 1-hour price (55 of 55). The opposite change caused no miss (12 of 12). List prices at just over 100,000 tokens, with `max_tokens` at 16, were:

| Model | Turn that read the cache | First 1-hour request adding a turn |
| --- | --- | --- |
| Claude Fable 5.1 | $0.026 USD | $2.01 USD |
| Claude Opus 5.5 | $0.020 USD | $0.80 USD |
| Claude Sonnet 5.5 | $0.010 USD | $0.40 USD |
| Claude Haiku 5.5 (long context prices) | $0.005 USD | $0.10 USD |